**Q: I believe the Claude Code Base Action can load my Claude Code settings from a file, so I don't have to paste JSON into the workflow. True?**

True. The `settings` input of the Claude Code Base Action accepts either a path to a settings JSON file or an inline JSON string. It supports all Claude Code settings options. Among them, `model` overrides the default model, `env` sets environment variables for the session, `permissions` controls tool usage permissions, `hooks` defines pre/post tool execution hooks, and `includeCoAuthoredBy` includes co-authored-by in git commits. The file form looks like this:

```yaml
- name: Run Claude Code with settings file
  uses: anthropics/claude-code-base-action@beta
  with:
    prompt: "Your prompt here"
    settings: "path/to/settings.json"
    anthropic_api_key: ${{ secrets.ANTHROPIC_API_KEY }}
```